**Where the Claude Code plugin goes in a remote JetBrains setup**

A developer using JetBrains Remote Development has to decide which machine gets the Claude Code plugin. The local client is the wrong choice; the plugin must live on the remote host. If Claude Code features don't appear in a remote session, the install location is worth checking. The menu path for a host-side install is **Settings → Plugin (Host)**.